**I'm an HR business partner, new to this. When legal sends me an investigation summary made with the employment-legal plugin, what should I expect to find in it?**

Expect three things. The internal-investigation skill in Anthropic's claude-for-legal employment-legal plugin defines the HR summary as a factual account of what happened with no legal analysis, a finding on each allegation, and a recommended action. Each finding uses one of three labels: Sustained, Not Sustained or Inconclusive.

The header for this summary type reads "Confidential — HR Use Only — Do Not Distribute". The document exists to support HR's decision on disciplinary action, so it is narrower than the full investigation memo that the attorney works from.